**Troubleshooting: working directory problems with a self-hosted Managed Agents worker**

This entry covers self-hosted sandbox workers for Claude Managed Agents (beta). A worker claims sessions from a queue, and its working directory is the path passed as `workdir` to the Python SDK's `EnvironmentWorker`.

**The host is new and `/workspace` is missing.** The directory has to be in place before the worker starts. Create it first, then give write access to the user account that the worker runs under.

**`mkdir` fails to create `/workspace` on a Mac.** The root volume on macOS is read-only, so a directory cannot be made there. Create `~/workspace` in your home directory instead.

**You created `~/workspace` and passed that literal string to the SDK.** The SDK leaves `~` unexpanded. Print the absolute path and use that output wherever `/workspace` would have appeared:

```bash
echo ~/workspace
```

**One session finds files that another session left behind.** Check where your sessions run. With the in-process pattern, the worker that claims a session also executes its tool calls, and it does so in one working directory that all its sessions share. The quickstart setup, a single continuously polling `ant` CLI worker, works like this. If sessions need to begin from a fresh filesystem, move to sandbox per session, where a poller launches a new sandbox for each session it claims. The same pattern is the one to choose for resource limits or per-session network controls, and a Helm chart covers deployment on Kubernetes.